**A colleague mentioned Claude Marketplace and I'm new to all this. Is it somewhere I can actually buy things, or just a directory to look through?**

It serves both purposes. Anthropic describes Claude Marketplace as the place where teams find partner tools and services to help them get more from Claude. Buyers can browse all of the agents and products offered there, and they can request to buy from any listing. A purchase therefore starts with a request made from the listing for the partner product. As of Anthropic's November 4, 2026 announcement, the marketplace had over 25 partner agents and products.